**Taking user input in a Claude Code mod's interface**

A Claude Code mod that needs the user to act, not only read, draws controls. Only one of them is in use at a time, the one holding the focus, and Tab is the key that moves the user between them. Three interface elements are controls: `Button`, `Input` and `Select`. Other elements serve other purposes, such as `Text`, `Markdown` and `Link` for showing text, `Code` for code and changes, and `Box` for arranging elements.